An administrator at a design agency set `DISABLE_AUTOUPDATER` in Claude Code's managed settings and assumed that all plugin updates had ended. Yet a designer who never opens **Code** finds her plugins refreshing about daily in Claude Desktop on third-party (3P).

Her updates come from the **Sync automatically** switch, which marketplaces that users add outside **Code** have in Claude Desktop 20.12914.0 or later. Claude Desktop performs these updates, and `DISABLE_AUTOUPDATER` doesn't stop them.

Any one of three Claude Desktop keys does: `disableAutoUpdates` set to `true`, which also stops the app's own updates; `disableNonessentialTelemetry` set to `true`, which also stops product analytics and Claude Code's other nonessential requests to Anthropic; or `userPluginMarketplacesEnabled` set to `false`, which also hides marketplaces that the organization didn't provision. A user's `FORCE_AUTOUPDATE_PLUGINS` setting doesn't turn these sync updates back on.